**Q: Must I confirm every tool-use event that a Claude Managed Agents session emits? My PHP code currently prompts the user on all of them.**

Only the paused ones need a decision. In the Anthropic PHP SDK's beta Managed Agents stream, a tool-use event exposes `$event->evaluatedPermission`, and the value `'ask'` means the session is holding that call until your client decides. Prompt only in that case. The check has to cover two event types: `agent.tool_use` and `agent.mcp_tool_use`, the latter for tools from an MCP server. Testing just the first type would leave paused MCP calls unanswered.

```php
$isToolUse = in_array($event->type, ['agent.tool_use', 'agent.mcp_tool_use'], true);

if ($isToolUse && $event->evaluatedPermission === 'ask') {
    // paused: send a tool confirmation with 'allow' or 'deny'
}
```